**Since `iss` is only a SHOULD for MCP authorization servers, is it worth implementing yet? And should my client refuse every response without it to be future-proof?**

Implement it now, but don't make that blanket refusal. In the 2026-07-28 version of the MCP authorization specification, including the `iss` issuer parameter in authorization responses is a SHOULD for authorization servers, and a future revision is expected to raise it to MUST. Implementers are encouraged to emit and validate `iss` already so the transition is easier. Client behavior for a missing `iss` stays tied to the metadata field `authorization_response_iss_parameter_supported` until that revision defines the upgrade path: reject when it is `true`, and proceed when it is `false` or absent.